**Who decides which templates a Claude organization uses**

The decision about which templates an organization works with in Claude belongs to its admins. This admin control covers artifact templates, and Anthropic's changelog put it this way: "admins choose which artifact templates their organization uses." The control was announced when Claude Docs, Claude Slides, and Claude Design left beta and became available on every plan, including Free.